To keep configuration short, the developer of a climbing gym's route-description tool builds every Claude hostname from one template: a service name, a region, then `.api.aws`. The tool can be switched among three ways of calling Claude through AWS, and the template produces the wrong address for one of them.

The three base URLs don't share a single pattern:

```text
Claude Platform on AWS:           aws-external-anthropic.{region}.api.aws
Amazon Bedrock (bedrock-mantle):  bedrock-mantle.{region}.api.aws
Amazon Bedrock (bedrock-runtime): bedrock-runtime.{region}.amazonaws.com
```

Claude Platform on AWS, which Anthropic operates, and the AWS-operated `bedrock-mantle` offering both end in `.api.aws`. The `bedrock-runtime` offering ends in `.amazonaws.com`. Also easy to miss is the prefix for Claude Platform on AWS, which is `aws-external-anthropic` and contains no mention of Bedrock. The fix is to store all three base URLs in full and substitute only `{region}`.